Array fields on a Claude Managed Agents agent update (`POST /v1/agents/{id}`) follow wholesale replacement. The rule covers `tools`, `mcp_servers` and `skills`: the list in the request becomes the agent's entire list, so any stored entry absent from it is dropped. Either `null` or an empty array `[]` clears the field. An array left out of the request altogether is preserved.

```json
{"mcp_servers": [], "skills": null}
```

After this update the agent has no MCP servers and no skills, and its `tools` are unchanged.